# Reference card: why a field or claim is absent

Several values in signing in with Claude, a Beta Service, appear only under a condition. An app's parser should treat them as optional.

**In the token response**

- `id_token` comes back only if `scope` includes `openid`. Without it, nothing in the response identifies the person.
- `refresh_token` requires that the sign-in included `offline_access`.
- `refresh_token_expires_in`, the seconds left on the refresh token, disappears whenever there is no refresh token.

**In the ID token**

- `nonce` repeats what the app sent in the authorization request, so sending none yields none.
- `name`, the full name on the Claude account, has two conditions: the request includes the `profile` scope, and the account has a name.
- `email`, the account's address, depends on the `email` scope. Its presence doesn't guarantee delivery. An Apple relay address on `privaterelay.appleid.com` or `private.icloud.com` might not receive the app's messages, so the app asks for a contact address.
- `amr` reports how the person signed in to Claude, as a one-value array. `otp` stands for an emailed sign-in link, sign-in code or organization invite link, and `fed` for Google, Apple, Microsoft or single sign-on. Any other case omits the claim.
- `auth_time` gives the time the person last authenticated to Claude. An ID token from a refresh doesn't have it, and also lacks `nonce`, `email_verified` and `amr`.

**Example.** A request with the scope `openid email` and no `nonce` returns an ID token with `email` but without `name` or `nonce`. The token response has neither `refresh_token` nor `refresh_token_expires_in`.